Delegating the execution of custom tools in Claude Managed Agents does not delegate their approval. A developer who sets a tool's `permission_policy` to `auto` might expect every call to resolve without help, yet `auto` can still evaluate a call as `ask`. Something in the application has to answer with a `user.tool_confirmation` that allows or denies it, and that job belongs to your event loop. The component that executes the approved calls, the session tool runner in the Python, TypeScript and Go SDKs, leaves it there. Upgrade to the latest SDK before using `auto` or `always_ask` with it.